Someone on a water-treatment operator training team typed a beta header from memory, and every request asking for a backup model now comes back as a 400 error.

Server-side fallback, the Claude API beta that retries a classifier-refused request on another model, has exactly two headers that enable its `fallbacks` field. Under any other `server-side-fallback` beta, the field returns a 400 error, so a wrong date explains the symptom.

| Header | `"default"` | List of models |
| --- | --- | --- |
| `server-side-fallback-2026-07-01` | Accepted | Accepted |
| `server-side-fallback-2026-06-01` | 400 error | Accepted |

If the team names its own backup models, either header works. To let Anthropic's routing choose with `"fallbacks": "default"`, it needs `server-side-fallback-2026-07-01`, since the June header rejects that value.